**Tunnels API and the older Admin API endpoints**

The Claude API's Tunnels API, which includes `GET /v1/tunnels`, supersedes the Admin API endpoints at `/v1/organizations/tunnels`. The older endpoints have not been removed at once: they remain available during a migration window. The Tunnels API itself is in research preview, requires the `anthropic-beta: mcp-tunnels-2026-06-22` header, and may change without a deprecation period.